The API model ID `claude-opus-5` appears in Swift as `.opus5`, a constant that follows the ID and brings that model's capabilities with it. A newly released Claude model gets its own constant in a release of the package. To see which ones are available in Claude for Foundation Models, the beta package for Apple's Foundation Models framework, open Xcode and check `ClaudeModel`, the model identifier type.